**A colleague told me that when you pick from Claude's brainstormed list in the doc-coauthoring workflow, you're meant to give a short reason for your choices. Is that really part of it?**

It is. In the Curation step of the doc-coauthoring skill, published in Anthropic's anthropics/skills repository, Claude is told to ask which of the numbered brainstormed points should be kept, removed or combined, and to request brief justifications. The stated purpose of those justifications is to help Claude learn your priorities for the next sections. The skill has Claude show example replies, including:

- "Keep 1,4,7,9"
- "Remove 3 (duplicates 1)"
- "Remove 6 (audience already knows this)"
- "Combine 11 and 12"

As the two "Remove" examples show, a few words in parentheses are enough of a reason.